**New to this. After a Claude batch finishes, how do I tell which answer belongs to which of my questions?**

Use the ID that you gave each request. When building a batch for the Message Batches API in Java, you set `.customId("request-1")` on every `BatchCreateParams.Request`. Each result carries that value back through `customId()`. Results arrive in any order, so the third result is not necessarily the answer to the third question. Key by `customId()`, never by position:

```java
try (StreamResponse<MessageBatchIndividualResponse> results =
        client.messages().batches().resultsStreaming(batch.id())) {
    results.stream().forEach(response -> {
        String id = response.customId();
        System.out.println("Result for " + id);
    });
}
```

A practical approach is to keep a map from each custom ID to its original question and look up every result there.